`credential supplier failed` is the text to search for in the log of a self-hosted Claude Managed Agents server when the `oauth_exchange` supplier can't get a short-lived token for your model gateway. The matching line gives the reason. The failure can come from either step: the assertion callback that you built, or your OAuth token endpoint. In both cases the turn ends with a `session.error` event whose type is `model_request_failed_error`. The session itself remains usable.